**Q: I've used Claude for a long time, mostly in a desktop browser, sometimes on my phone. I believe the in-artifact editing beta covered mobile browsers too. Did it?**

Yes. When Anthropic announced the beta for asking Claude from inside an artifact on November 30, 2026, it named three places where the rollout was happening: Claude on the web, Claude Desktop, and mobile browsers. Your desktop browser and your phone's browser both fall within that list.

The account matters as well as the platform. The beta was rolling out to some Pro, Max, and Ultra accounts, which means an account on one of those plans might not have received it on any of the three.